An elevator-maintenance company lets each regional office choose its Claude model and cloud for a fault-diagnosis assistant. The developer needs an allowlist of setups where the rules for reusing Claude's earlier reasoning are settled.

Those rules are preserved thinking, which determines whether a model can use a thinking block that you send back from an earlier turn. The feature is stable for nine model IDs:

```text
claude-fable-5-2
claude-mythos-5-2
claude-fable-5-1
claude-mythos-5-1
claude-opus-5-6
claude-opus-5-5
claude-sonnet-5-6
claude-sonnet-5-5
claude-haiku-5-5
```

Its stable platforms are the Claude API, Amazon Bedrock, Amazon Bedrock (bedrock-runtime), Claude Platform on AWS, Claude Models on Google Cloud in both Anthropic managed and Google managed forms, and Microsoft Foundry. Being on the list doesn't mean that two models share reasoning: each reads only some other models' thinking blocks.